Put three private MCP servers behind an MCP tunnel on Claude Platform (research preview) and they are exposed as three subdomains of your tunnel domain, one apiece. The proxy, the container in your network that routes tunnel traffic, uses a request's hostname to pick among them. A server in this position is sometimes described as routed or tunneled, and the canonical term for it is upstream MCP server.